A freelance photographer has never done a proper monthly check of his accounts. He worries that an assistant will race ahead without him, and one of his payment services isn't hooked up yet.

With the month-end-prep skill in Anthropic's small-business plugin, he starts by connecting his bookkeeping ledger and at least one payment processor, then says "let's close the month." The skill tells Claude to work through the checklist steps in order and to pause for his input at each gate before moving forward. Every step has a completion state, and Claude is told not to advance until the current step is settled. For the service he hasn't linked, the skill has a fallback: when a connector is missing, Claude asks for a CSV export rather than silently skipping the step.